# Switching model or MCP servers in the middle of a turn

Changing the model, the user profile, the workspace or which MCP servers are used is not allowed while continuing a turn that ended early, and most other request fields must stay fixed too. This constraint applies to a resume on an Anthropic Go SDK message thread, the beta feature that stores the conversation on the server, where a `Send` with no messages resumes under the `resumption-2026-10-08` beta with `Resumption` enabled.